# Choosing how to stop Claude's automatic replies on Claude Code artifacts

A Claude Code session (v2.1.228 or later) watches the artifacts it publishes to claude.ai, and Claude can reply on its own to comments sent to it. Three controls stop those replies. They differ in scope and in how reversible they are.

| Control | Scope | How long it lasts |
|---|---|---|
| Ctrl+C once at an idle, empty prompt | Every artifact the session watches | Until you send your next message |
| Stop the task in `/tasks` | That one artifact | Through republishing and through resuming the session later |
| `Ctrl+X Ctrl+K` twice within 3 seconds | Every artifact | The rest of the session |

**For a short pause, press Ctrl+C once.** The prompt must be idle and empty. Replies come back after your next message.

**To silence one artifact, use `/tasks`.** The command shows the artifacts your session is watching. Watches that Claude Code started by itself sit under the **System tasks** row, and pressing `Enter` on that row lists them. Stopping a task is durable: publishing the artifact again doesn't bring replies back, and the stop still holds in a resumed session. You may ask Claude to resume replies on that artifact, but Claude can't always do so.

**To end all replies for the session, press `Ctrl+X Ctrl+K` twice within 3 seconds.** This chord also stops every running background subagent, so consider what else is running first. A request to Claude to resume replies does not reverse it.